**Does Claude notice if I paste text out of a blocked doc?**

It doesn't. Sensitivity label blocking, the Enterprise plan setting that keeps Claude for Excel, PowerPoint, Word, and Outlook away from documents and email with chosen Microsoft Purview sensitivity labels, does not cover text that you paste or type. The setting applies when you sign in with an account in your Claude organization. While a Word document has a blocked label, the task pane shows "Claude is unavailable for this document". A paragraph copied out of that document and pasted somewhere else is outside what label blocking covers, and the same is true of wording that you retype by hand.